**Calling List RBAC Roles with curl**

List RBAC Roles, a beta Claude API endpoint available to Claude Enterprise organizations only, can be called from the shell with curl. The command below sends a GET request with two headers. `Authorization` carries the API key from the `ANTHROPIC_API_KEY` environment variable as a bearer token. `anthropic-version` is set to `2026-10-21` here and is optional for this endpoint.

```bash
curl https://api.anthropic.com/v1/organizations/rbac_roles \
    -H 'anthropic-version: 2026-10-21' \
    -H "Authorization: Bearer $ANTHROPIC_API_KEY"
```